# Answering the token request for a workload authorization grant

Agents in Claude Managed Agents can reach an MCP server under their own identity through workload authorization grants, a beta feature that is available by request. A grant is a short-lived JSON Web Token (JWT) that Anthropic signs and sends to the OAuth authorization server in front of the MCP server. After the authorization server has verified the grant, it has two possible answers.

When all checks succeed, the answer is a bearer access token. The token's audience must be limited to the `resource` value that arrived in the token request, which names the MCP server that the agent wants to use. A successful response looks like this:

```json
{
  "access_token": "eyJhbGciOiJSUzI1NiIs...",
  "token_type": "Bearer",
  "expires_in": 300,
  "scope": "tickets:read"
}
```

The `expires_in` field belongs in every successful response, because Anthropic relies on it to renew the token ahead of its expiry. The response carries no refresh token. Renewal in this flow works by Anthropic signing a fresh grant, so the authorization server shouldn't issue one.

When any check fails, the answer is a standard OAuth error. `invalid_grant` and `invalid_scope` are two such errors.

The MCP server itself has an ordinary job. It receives the access token and validates it in the same way that it validates access tokens from any other flow. The grant-specific work takes place at the token endpoint.